The builder of an e-learning platform wants background workers that each check one course's auto-grading scripts, and needs to know what a single worker's request looks like. The subagent in Anthropic's orchestration mode example shows it with the Python SDK and `claude-opus-5-6`. It opens a stream in a `with` block, collects the finished message, and adds the content to the history as an assistant turn so the next request carries it.

```python
with client.messages.stream(
    model=model,
    max_tokens=64000,
    system=subagent_system,
    output_config={"effort": EFFORT},
    tools=[BASH_TOOL, REPORT_TOOL],
    messages=messages,
    timeout=REQUEST_TIMEOUT_SECONDS,
) as stream:
    response = stream.get_final_message()
messages.append({"role": "assistant", "content": response.content})
```

Here `subagent_system` is the worker's system prompt, `EFFORT` is `"xhigh"`, and `REQUEST_TIMEOUT_SECONDS` is 600. The two tools are the `bash_20250124` tool and a custom `report_findings` tool that the worker calls when it is done.